**Detect, Adjudicate and Synthesize compared**

The fraud-detection skill in the anthropics/healthcare repository investigates Medicare and Medicaid claims through a single workflow script. Claude starts it by calling the Workflow tool with `scriptPath` set to `${CLAUDE_PLUGIN_ROOT}/skills/fraud-detection/workflows/investigate.js` and six `args`: `corpusDb`, `quarter`, `lob`, `pluginRoot`, `dataRoot` and `outDir`. The `/workflows` command lets the user follow the fan-out as it happens. The workflow has three stages, which differ in who does the work and what they may change.

| Stage | Who works | What it does |
|---|---|---|
| Detect | `scripts/screen.js`, with zero model involvement | Runs the deterministic sweep and writes `referrals.detect.json` |
| Adjudicate | One agent per judgment-required finding (D2, D4, D7, D13) | Sets `status` and `adjudication.reason`; mechanical detectors auto-confirm |
| Synthesize | One agent per provider | Writes the investigator narrative, plus novel-lead discovery with adversarial verification |

The two model-driven stages split their work along different lines. Adjudicate assigns an agent to each individual finding that needs judgment, whereas Synthesize assigns one to each provider. Adjudicate can only move findings in one direction: it may dismiss or downgrade them, and it may never add one.

These stages carry out the skill's three-tier design. Claims are screened against the public rulebook (NCCI MUE, OIG LEIE, CMS enrollment and PFS). A deterministic floor does the detecting, the model judges and narrates above it, and each dollar or rule allegation can be traced back down to the floor.